**Q: What breaks if I restart the OpenShell gateway under Anthropic's openshell-policy quickstart?**

Two things, according to its architecture document. First, every Claude Managed Agents session on the host is interrupted: OpenShell's Docker driver stops every sandbox when the gateway shuts down, and worker connections run through the gateway. Second, the audit trail gets a gap. The gateway's log buffer is in memory, so the gap covers every sandbox for which the collector, the part that reads the gateway's stream, held a cursor, whether that sandbox was running or not. After that, `shrink`, which turns observed use into a policy diff, refuses on every profile for a full window. The document suggests, as an open improvement, that `shrink` could ignore gaps on sandboxes that had no worker at the time.